Charm Industrial uses Claude in geological research to assemble fragmented data from state and county databases and identify potential carbon storage sites. The carbon removal company permanently stores carbon-rich bio-oil in underground wells. According to Anthropic's case study, this use of Claude dramatically reduces the time needed to evaluate new sites and to prepare permitting documentation.